**Where to find a carousel template**

Authors preparing the 3–5 PNG screenshots for an MCP App's listing in the Claude Connectors Directory can start from an existing carousel template. MCP Apps, the remote MCP servers that show interactive UI, include these images with their submission. The template is hosted on Figma at https://www.figma.com/community/file/1597641111449594397/mcp-apps-for-claude, in what is called the Anthropic MCP Apps Figma community file.